The seo-ai-visibility audit checklist in Anthropic's Small Business plugin gives a usual order for fixes, which it says holds for most small sites:

1. Unblock crawlers that are accidentally disallowed.
2. Fix content that only renders in JavaScript.
3. Correct wrong or contradictory facts.
4. Add schema.org structured data.
5. Publish llms.txt.
6. Claim and complete business listings.
7. Fix titles and meta descriptions.
8. Rewrite thin or unanswering content.